To work out when Claude wants a table-availability lookup, a restaurant booking bot scans replies for phrases such as "let me check". The guess is fragile, and it yields no party size or date to pass along.

Client-side tool use in the Claude API makes the request explicit. A response's `content` is a list of typed blocks, and a request to run a tool arrives as a `tool_use` block. Anthropic's Python support chatbot example, which uses `claude-opus-5-6`, inspects the last block:

```python
if response_message.content[-1].type == "tool_use":
    tool_use = response_message.content[-1]
    func_name = tool_use.name
    func_params = tool_use.input
    tool_use_id = tool_use.id
```

`response_message` is the return value of `messages.create`. The block's `name` identifies the function to run, `input` carries its arguments, and `id` is the tool use ID that the application quotes when returning the result. The booking bot defines its lookup as a tool and adopts this check.